The earnings command in the equity-research plugin of Anthropic's anthropics/financial-services repository tells Claude to search for the latest versions of five inputs when preparing an earnings update. They are the earnings release (press release), the 10-Q filing from SEC EDGAR, the earnings call transcript, the investor presentation or supplemental materials, and consensus estimates from Bloomberg/FactSet.